Per-chapter or per-service PDFs are the Medicaid policy format of about 30 states, according to REFERENCE-DATA.md in the fraud-detection skill of Anthropic's healthcare repository. Examples include TX, FL, PA, IL, NC, VA, WA, AZ and MA. These documents can be fetched directly with `curl`, using the URL pattern kept in the state's config. A separate architecture, the monolithic single PDF, applies to Michigan and Wyoming: `curl` works there too, and the chapters are `#page=` anchors within the one file.